The `k12-check-for-understanding` skill from Anthropic gives Claude two instructions about figures when its formative math check is made as a slide deck. A figure that has to be exact is drawn with a short Python script, using matplotlib or plain SVG. The figure also gets alt text, written by the same rule as a figure's `<desc>` description: "enough to work the item, never the item's work done."